**Q: If I schedule a daily `ant models list`, will that keep my Anthropic CLI login from ever lapsing?**

No. The profile that `ant auth login` saves holds a refresh token, which `ant` (the Claude API command-line tool) uses to renew its short-lived access tokens. That refresh token has a hard expiry, and activity doesn't move it later, so the profile eventually stops authenticating despite the daily call.

When a profile that worked before starts getting authentication failures, sign in again before you investigate anything else:

```sh
ant auth login
ant auth login --profile <name>   # for a named profile
```

If the failure comes through the Ruby gem, check the Ruby SDK's own guidance first. For unattended jobs on CI, servers or containers, use Workload Identity Federation, because interactive login is meant for development on your own machine.